**Q: I'm about to turn off "Allow signing in to apps without an API key" in our Claude Console org. That only touches Claude Code, and nothing needs preparing, right?**

Both assumptions are wrong. Developers who sign in to Claude Code with Console need two things to keep signing in to your organization. The **Allow creating new API keys** setting on the Security page must be on, and each developer needs a role that can create API keys, such as the Claude Code role or the Developer role.

The change also reaches beyond Claude Code. Users will no longer be able to run `ant auth login` or sign in to Claude Desktop with a Console account. Have them use an API key with `ant`, and set up Claude Desktop with an API key as well.